**Using `jsonSchemaOutputFormat()` in TypeScript**

Import `jsonSchemaOutputFormat()` from `@anthropic-ai/sdk/helpers/json-schema` and hand it a plain JSON schema. Its return value goes in `output_config.format` on `client.messages.parse()`, which requests Claude's structured outputs, and the parsed object shows up at `response.parsed_output`. The helper doesn't validate the response, so violations of constraints that the API doesn't support, such as `minimum`, go uncaught.

```typescript
import { jsonSchemaOutputFormat } from "@anthropic-ai/sdk/helpers/json-schema";

const client = new Anthropic();

const response = await client.messages.parse({
  model: "claude-opus-5-6",
  max_tokens: 1024,
  messages: [{ role: "user", content: "Extract the name: John Smith wants a demo." }],
  output_config: {
    format: jsonSchemaOutputFormat({
      type: "object",
      properties: { name: { type: "string" } },
      required: ["name"],
      additionalProperties: false
    } as const)
  }
});
console.log(response.parsed_output);
```